Staff at a veterinary clinic use a note-drafting tool built on the Claude API. One kind of request keeps coming back declined even though backup models are configured, and the developer has run out of ideas and wants to open a support ticket.

The tool relies on server-side fallback, the beta feature (`server-side-fallback-2026-07-01`) that retries a refused request on another model. For a problem with it, send support two things: the request ID and the response's `stop_details`. Logging both for every refused response means they are ready when a ticket is needed.

A last look at the response may explain the refusal first. Read `stop_details` together with `usage.iterations`. A `fallback_message` entry shows that a fallback model ran and declined too, so the request needs rephrasing. If `recommended_model` names a model, that model was rate limited or overloaded.